**I worry that a course like Teaching AI Fluency will push one fixed method on me. Does the Description-Discernment lesson leave room for how I teach?**

It does, and it asks you to think about that directly. The lesson on the Description-Discernment loop, which covers teaching students to build shared context with AI through sustained conversation, includes a reflection for instructors with two questions. One asks which approaches best fit the learning objectives that you have for your students. The other asks which approaches best fit your personal teaching style and preferences. In this Claude Academy course, you weigh the approaches against your own goals and habits and judge the fit yourself.